# Pre-upgrade checklist for a Claude Pro, Max, or Ultra subscriber creating a team

Work through these checks before moving from an individual Claude subscription to the Team plan. An in-place upgrade can end the personal subscription, so the choices below are best made in advance.

**Decide whether the personal subscription should continue.** A consultant might want the Team plan for a new company and still keep an individual Max subscription for personal projects. The team-creation flow has an opt-out box for this, "Keep your personal account separate". Checking it during the upgrade leaves the Pro, Max, or Ultra subscription active. In an in-place upgrade, by contrast, a subscription bought directly from Anthropic is cancelled automatically with a prorated refund.

**Find out whether the subscription came from the Apple App Store.** In-place upgrades for App Store sign-ups don't work the same way as those for subscriptions bought from Anthropic or Google Play. Read "Get started with the Team plan" in the Claude Help Center before continuing.

**Note any credits left on the account.** Unused credits purchased directly from Anthropic are refunded as part of an in-place upgrade to Team.

**Have an accepted card ready.** The Team plan can be paid with a credit card, a debit card, or a prepaid card. An ACH bank transfer, or any other form of payment, isn't accepted at this time.